Before routing a post-refusal retry through different credentials, check which cloud is serving Claude. Three offerings have no workspaces: Claude Models on Google Cloud (Google managed), Amazon Bedrock and Amazon Bedrock (bedrock-runtime). There, the token that a refusal returns is tied to the identity of the caller. That token belongs to fallback credit, the Messages API beta that bills a retry on another model as if the conversation had been on that model from the start.